Less administrative work and more time with the people they serve: that is the outcome Anthropic describes for healthcare organizations that use Claude. Anthropic pairs the promise of speed with three things it says are not given up along the way, namely accuracy, safety, and compliance. The intended audience spans small and large teams, from health startups to enterprise organizations. This positioning opens the Claude healthcare solutions page on claude.com.